A developer building a checkout-testing agent for an online shoe store sees Claude report "the page didn't update" with no clue why. She has been copying browser error messages into the prompt by hand.

The browser use tool (`browser_toolset_20260801`), which lets Claude operate a browser that her application runs, has two members for this. `read_console` returns a tab's console entries, each a log, warning, or error. `read_network` returns the tab's requests, each with method, URL, status, MIME type, and timing. Both answer in text, one line per entry, covering what accumulated since the previous read of that tab.

Both are disabled by default. Once her executor (the code that runs Claude's calls) implements them, she turns them on:

```json
{
  "type": "browser_toolset_20260801",
  "configs": {
    "read_console": { "enabled": true },
    "read_network": { "enabled": true }
  }
}
```